**Q: We have an internal component that already issues Google access tokens. Can the Anthropic Google Cloud client use those, and how often will it ask for one?**

Yes. Give the `AnthropicGoogleCloud` client, from the TypeScript package `@anthropic-ai/google-cloud-sdk`, a `bearerTokenProvider` function that returns your token:

```ts
import { AnthropicGoogleCloud } from '@anthropic-ai/google-cloud-sdk';

const client = new AnthropicGoogleCloud({
  project: 'my-gcp-project',
  workspaceId: 'wrkspc_...',
  bearerTokenProvider: async () => myTokenSource.getAccessToken(),
});
```

Here `myTokenSource` stands for your own token-minting object. The client invokes the provider on every request, so expect one call for each request to Claude Models on Google Cloud (Anthropic managed). It also sits first in the precedence order, ahead of `googleAuth` / `authClient` and Application Default Credentials.